**Q: The denial message I wrote for srt has accented letters, and when git prints it they've all turned into question marks. Why?**

That substitution is deliberate. A client that authenticates to the proxy, as the `GIT_SSH_COMMAND` injected by Anthropic Sandbox Runtime (srt) does, receives the `network.deniedDomainReasons` reason as the status phrase of the `403` answering its CONNECT. This delivery works on any port, and the status phrase is what that command, and many an HTTP client, prints.

In the status phrase the reason is cleaned and cut as it is in the violation line, and every non-ASCII character becomes `?`. srt does this because clients disagree on how to read such a character in a status line.